# How to prepare a Linux device or SSH host for the Claude Desktop Code sandbox

On Linux, the sandbox that limits shell commands in Claude Desktop Code sessions relies on the `bubblewrap` and `socat` packages. Install them in two stages. As soon as both are present, a user for whom `bubblewrap` can't start sees every sandboxed shell command fail.

1. **Install `bubblewrap` only.** Leave `socat` off the machine for now.
2. **Sign in as one of the users who run sessions.** A root login is the wrong place for the test, and so is a shell reached through `su` or `sudo`.
3. **Test whether `bubblewrap` starts.** The second line prints the exit status of the first.

   ```bash
   bwrap --unshare-user --unshare-net --dev-bind / / /bin/true
   echo $?
   ```

   If logins on the machine map to different SELinux users, repeat the test with one login from each mapping.
4. **Act on the status.** When all runs print `0`, install `socat`; on Ubuntu 24.04 and later, look into AppArmor before you do. When even one run prints something else, keep `socat` off that machine.

## After a failed test

Two causes can be removed, after which you run the test again. One is that user namespaces aren't allowed, as happens where `user.max_user_namespaces` is `0`; you can allow them. The other is AppArmor on Ubuntu 24.04 and later.

## While `socat` is absent

Shell commands on the machine run unsandboxed, unless a setting requires the sandbox.